Class reminders from a language school have started going missing. The operations coordinator sees that some WhatsApp messages fail outright, others never show a final status, and the school's standing as a sender seems to have shifted since last month. She has no idea whether the cause lies in the message templates or somewhere else.

For troubleshooting like this, Automations.app's WhatsApp Business Skills plugin in the Claude marketplace includes the skill `whatsapp-deliverability-and-quality`. The listing states that it diagnoses WhatsApp message failures, quality issues, status gaps, templates and sender-health changes. Her symptoms map onto those terms: the failed reminders are message failures, the missing final statuses are status gaps, and the shift in standing is a sender-health change. Templates, her own suspect, are on the list as well. The plugin's marketplace page has an "Add to Claude" button for installing it.